Filling in missing details about a contact or an account is called enrichment. On the company side, those details can be funding rounds, investors, headcount growth, industry, web traffic and the tech stack, meaning the technologies the company uses. On the people side, they are education, full work history, phone numbers and work emails. The Claude marketplace plugin that lists both sets under "People and company enrichment" is Crustdata.